The listing works: a board-game publisher's developer can see that the agent produced a rules sheet, and holds an entry `f` from `client.beta.files.list`. What remains is getting the contents onto the build server's disk.

In the Python SDK, this takes two steps. `client.beta.files.download(f.id)` accepts the file's ID and hands back a content object, and that object's `write_to_file(out_path)` method stores it locally. For files that come from a Claude Managed Agents session, the choice of `out_path` needs care. `f.filename` is untrusted, so it never serves as a path; the destination is built from `f.id`.

```python
import os

file_content = client.beta.files.download(f.id)
out_path = os.path.join(out_dir, f.id)
file_content.write_to_file(out_path)
```

Here `out_dir` is an existing local folder. Entries whose `downloadable` is false, such as mounted inputs, should be skipped first. The calls sit in the SDK's `client.beta` namespace.